**Q: A colleague told me the dose reduction ladder in Anthropic's clinical-trial-protocol skill goes 100%, 75%, 50%, then stop. Is that correct?**

Your colleague has it right. The skill, in the anthropics/healthcare repository, gives Claude this four-level template for protocol Section 6.2 when dose modifications are required:

| Dose Level | [Drug Name] Dose | % of Starting Dose |
|---|---|---|
| Level 0 (Starting) | [Full dose, e.g., 200 mg] | 100% |
| Level -1 | [Reduced dose, e.g., 150 mg] | 75% |
| Level -2 | [Further reduced, e.g., 100 mg] | 50% |
| Level -3 | Discontinue | 0% |

The milligram amounts in brackets are placeholder examples, so they are not doses for any particular drug. Level -3 has no dose because it means discontinuing.